**Q: My Zoom Video SDK app for Windows shows "The code execution cannot proceed because sdk.dll was not found." Could I fix this by just copying the SDK's DLLs into the output folder by hand?**

Yes, that is one of two fixes in the Build Errors Guide of the Zoom plugin, which is part of Anthropic's knowledge-work-plugins repository. The message means that the SDK DLLs are not in the output directory. For the manual route, copy all DLLs from `SDK\bin\` to your output directory, and not only `sdk.dll`. The other fix is to add a Post-Build Event to the Visual Studio project so that the copy becomes part of the build:

```cmd
xcopy /Y /D "$(SolutionDir)SDK\bin\*.*" "$(OutDir)"
```